**Worked example: planning a cma-sandboxes release with pinned images**

A platform team is following the Kubernetes recipe in the anthropics/anthropic-cli repository and plans to use its Helm chart, `cma-sandboxes`, found under `sandboxes/kubernetes/chart`. Three questions come up.

*How far does one release reach?* A release covers the sandboxes of one environment and puts them in one namespace. The team has a single environment, so it plans one release named `cma` in a namespace also named `cma`.

*Which images will run?* By default, the chart's two images are pulled from `us-docker.pkg.dev/anthropic-public-registry/sandboxes`, at the same version as the chart. `image.registry` and `image.tag` override the location and the tag, and the team leaves both unset. It wants exact images, so it pins both by digest in `my-values.yaml`:

```yaml
image:
  dispatcherDigest: <dispatcher-digest>
  sandboxDigest: <sandbox-digest>
```

*Can sandboxes make outbound IPv6 connections?* An engineer looks for a switch and finds none. IPv6 egress remains closed in this chart, and there is no value that opens it.

With the rest of the values file filled in and the cluster prerequisites in place, the team installs from the OCI registry, substituting the chart version for `<version>`:

```sh
helm install cma oci://us-docker.pkg.dev/anthropic-public-registry/sandboxes/charts/cma-sandboxes --version <version> --namespace cma -f my-values.yaml
```

Running `helm template` with these same arguments would render the manifests without installing them.